**Worked Example: An Import, a New Campaign and a Monthly Recap**

Consider a hypothetical advertiser who runs Google Ads and wants to extend that work to Microsoft Advertising (Bing Ads) using Microsoft Ads Skills by PaidSync.ai, a plugin from the Claude marketplace.

The advertiser first decides how the plugin will see the account. One option is to provide Microsoft Advertising reports. The other is a live link through the bundled PaidSync connector, whose address is mcp.paidsync.ai. This advertiser picks the connector. The plugin's listing states that the skills ask for approval before any change, so the advertiser expects to be asked before anything is altered.

Next comes the move from Google Ads. The `microsoft-google-import-check` skill plans the import and checks it. It lays out what will carry over given the options chosen, across goals, audiences, account negatives and URL settings, and it points to the settings that need a second look afterwards.

The advertiser also wants a Search campaign that has no Google Ads counterpart, and writes a short brief for it. Working from the brief, `microsoft-campaign-build` produces a plan for the complete campaign. That plan includes a conversion goal, a budget and bid strategy, locations and location intent, networks, and themed ad groups.

At the end of the month, the advertiser asks `microsoft-results-recap` for a summary, which the skill can write for either a week or a month. The recap states in plain words the spend, clicks, conversions, cost per conversion and revenue, each set against target and against the period before.